**What a Claude Code mod uses to get work done**

A mod for Claude Code might need to fetch a URL, read a file, reach a process, send a request to a model, schedule timed work between events, send a message to another session, or give the user a new slash command and Claude a new tool. All of these actions go through one set of methods, called the mods API. Timing is a separate matter: an event such as `tool.call` or `command.run` determines the moment at which a hook (one of the mod's handler functions) fires, and the hook then acts by calling mods API methods.